After months of stable behavior, a server-maintenance agent on `claude-opus-5-6` gained the ability to look up vendor documentation online. It already had a client-side shell tool on the servers. Soon afterward, some commands meant for a server seemed to run somewhere else, though the developer had added no new way to run code.

On the Claude API, the web search and web fetch tools enable code execution automatically. An application that already supplies its own shell tool therefore ends up with a second execution environment, Anthropic's sandboxed container, which Claude has to tell apart from the first. System prompt instructions matter especially here. They should say that variables, files and state do not persist between environments, that `code_execution` is for general computation in the sandbox, that the client shell is for the user's local system, files and data, and that outputs must be included explicitly in later tool calls.